A Claude Managed Agents session, meaning a running agent instance in Anthropic's beta harness, stays open to input while the agent works. To steer it, the application sends additional user events, the same kind of message that carries any user turn, and these guide the agent mid-run. To change direction, the application can interrupt it. Steering or interrupting is the fifth and last step of the Managed Agents workflow.